AI Governance Legal is a plugin listed in the Claude marketplace. It handles four jobs for an AI governance practice. It triages proposed AI use cases against the user's registry, and it runs impact assessments across the regimes in scope. It also reviews vendor AI terms, looking for gaps on training-on-data and on liability. Its fourth job is keeping the user's AI policy current with practice.